**Value types to expect when summing legacy cost report rows**

Code that adds up spend from the Claude Enterprise Get Cost Over Time report has to convert text first, since the discounted cost and the list-price cost arrive as JSON strings. They are the `amount` and `list_amount` fields, both in fractional cents, alongside a `currency` of `"USD"`. The request count is a true number, but it turns null once results are grouped by `cost_type` or `token_type`; that field is `requests`. All four sit in the `results` rows of `GET /v1/organizations/analytics/cost_report`, a legacy Claude API endpoint (scope `read:analytics`). Fresh integrations belong on `GET /v1/organizations/analytics/cost`.